**Q: I summed the weekly rows in a Common Room manager report and got more than the total for the whole window. I think that's expected when the same record is worked in several weeks. Is it?**

Yes. The Common Room plugin's manager-report skill says the `records` metric, a count of distinct records, counts a record once per rep per period. A record that a rep works in two different weeks appears in both weekly rows, so weekly rows can sum to more than the total for the whole window.

Team totals have a related effect. They add the per-rep values, so a contact that two reps worked counts twice in the team figure.